**Two settings mention sites. Which one makes search look at mine?**

*Claude Managed Agents, `limited` networking. I want `web_search` to search `docs.example.com`.*

Use both, since they sit in different places. `allowed_hosts` belongs to the cloud environment's `networking` config, and under `limited` networking it applies to the `web_search` and `web_fetch` tools. `allowed_domains` belongs to the `web_search` tool. List `docs.example.com` in `allowed_hosts` first, then list it in `allowed_domains` too, which makes `web_search` search that site. The environment side looks like this:

```json
{
  "type": "limited",
  "allowed_hosts": ["docs.example.com"]
}
```

That entry serves more than the web tools, because a host in `allowed_hosts` is open to code running in the sandbox as well. Managed Agents is a beta feature.